**Glossary for cost-aware model selection on Claude Platform**

**Tail.** The hardest, most expensive slice of a workload. Compare candidate models on the hardest tenth of your tasks rather than on the median task, because the tasks a cheaper model fails decide the bill. The tail soaks up money even when every task succeeds: in one WideSearch run of 20 problems, two problems were responsible for 43% of the spend.

**Frontier model.** The most capable and most costly of the newest models Anthropic measured, which is Claude Fable 5.2.

**Multimodel strategy.** An architecture that uses more than one Claude model. It exists because of the tail: frontier intelligence is spent on the few hard tasks, and the rest of the workload doesn't pay frontier rates.

**Checkable output.** A result you can verify. High-volume and latency-sensitive work with checkable outputs is the kind of work that suits Claude Haiku 5.5.

**Cost per correct answer.** Spend divided by the number of right answers, so wrong answers raise the figure. On GPQA Diamond, Claude Haiku 5.5 at `medium` effort, its default, was 85% accurate, while Claude Opus 5.5 and Claude Sonnet 5.5 each scored 91%. A correct answer from Haiku 5.5 cost roughly a twentieth of one from Opus 5.5 and roughly a tenth of one from Sonnet 5.5.

**Cost per passed attempt.** The same idea for agent tasks graded pass or fail. On a Claude Managed Agents task set of 79 tasks, Claude Haiku 5.5 at `medium` effort passed 93% of attempts, and each passed attempt cost about $0.011 USD. That result comes from a single run.